A travel booking company runs the same Claude assistant on several clouds. The team wants travelers to see short notes between flight and hotel searches, and needs to know where that works.

Progress updates, the notes that supported models such as `claude-opus-5-6` write before tool calls, are in beta under the header `thinking-display-updates-2026-08-18`. The beta is available on the Claude API, Amazon Bedrock, Claude Platform on AWS, Microsoft Foundry, and Claude Models on Google Cloud, both Anthropic managed and Google managed.

Amazon Bedrock's bedrock-runtime takes the beta in a different place. There it goes in the `anthropic_beta` array of the request body:

```json
{ "anthropic_beta": ["thinking-display-updates-2026-08-18"] }
```

The feature is also eligible for zero data retention (ZDR), with restrictions that apply to Covered Models.